To compare cost and quality on research work, Anthropic ran Claude Sonnet 5.5, Claude Opus 5.5, Claude Fable 5.1 and Claude Fable 5.2 through the Messages API with adaptive thinking. The test subset held 50 tasks, split evenly between Chinese and English, of which the pre-release Claude Fable 5.2 ran 46. Every model-and-effort setting got 3 runs, at a single attempt per task. The tasks came from a pool of 132 covering 22 domains, scored with expert-derived binary rubrics. That pool is DeepResearch Bench II, published by Li et al. in 2026.